**Q: I'm porting a Messages API app over to Claude Managed Agents. My old requests carried a `thinking` object, and I can't find where it goes in the agent definition. What am I missing?**

Nothing is missing: a Managed Agents agent definition has no `thinking` field. Thinking, the reasoning that Claude does before it answers, is always on there, and Managed Agents chooses the thinking configuration itself. Leave that object out when you write the agent, including any `{"type": "disabled"}` value you used before.

You can still tune how much Claude thinks by setting effort on the agent's model. A session reports thinking with an `agent.thinking` event, and that event carries no text.